Render's official MCP server, the Render connector in the Claude marketplace, can run SQL against a user's Render Postgres database. That ability comes with a limit: the SQL is read-only. Like the server's other actions, these queries are scoped to a workspace that the user chooses. The server's tool list includes `query_render_postgres`.